# Work that resumes after a quit or update

Quitting Claude Desktop on third-party (3P), or updating it, doesn't necessarily end what Claude was doing. From version 19.39161.0, three kinds of work can pick up again at the next app start: scheduled runs, tasks started in the Claude tab, and local Code sessions. The interruption must have happened within the last 24 hours, and no one needs to be at the device. A user who doesn't want that continuation opens the run, task, or session and clicks **Stop** before quitting.